To avoid overfitting, the winning description from skill-creator's optimization loop is picked by its score on held-out test queries, not by its score on the training queries. Skill-creator is a skill in Anthropic's claude-plugins-official repository on GitHub, and the loop is run by its `scripts.run_loop` script. Two things come out at the end: an HTML report that opens in the browser with each iteration's results, and JSON output in which the chosen text appears as `best_description`.